An engineer on a cloud tooling team, Ngozi, has an Agent SDK application that launches Claude Code. She wanted to block only one kind of signed AWS request from the sandbox and leave the other kinds alone. After she added that single restriction to the app's launch settings, all three kinds were blocked.

Her app's launch settings are parent settings, meaning settings that a host passes when it starts Claude Code, and her administrator enabled them with `parentSettingsBehavior: "merge"`. Claude Code forwards a parent-supplied `sigv4` block in `sandbox.credentials` restriction-only. Only `deny` values are kept. In addition, a parent that defines a `sigv4` block at all pins all three request forms to `deny`: `streaming`, `presigned`, and `sigv4a`.

Ngozi cannot deny one form selectively from the parent channel. If she doesn't want her app to pin all three forms, she removes the `sigv4` block from the settings it passes.